Each setup task on Claude Platform on AWS asks for a different identifier, and they look alike. Writing the policy of a customer-managed encryption key (CMEK) calls for the service principal `aws-external-anthropic.amazonaws.com`. Creating an AWS PrivateLink interface endpoint calls for `com.amazonaws.{region}.aws-external-anthropic`. Requests are addressed to the host `aws-external-anthropic.{region}.api.aws`, which doubles as the private DNS name. Signing with SigV4 uses the bare service name, `aws-external-anthropic`.